A bootcamp student knows his project uses Next.js, but he has no idea how a documentation service labels that library internally or which releases it covers. In Context7, a Claude Code plugin from Upstash that fetches current library documentation, the tool for this job is `resolve-library-id`. It searches for libraries and returns two things. The first is a Context7-compatible identifier, the name by which Context7 refers to a library, such as:

```
/vercel/next.js
```

The second is the set of available versions for that library. With both results, the student has the identifier that Context7 recognizes and can see which version matches his project. The plugin's other tool, `query-docs`, handles fetching the documentation itself.